**Procurement hasn't settled on a platform: it could be Google-managed Google Cloud or either flavor of Microsoft Foundry. Which models keep interleaved thinking whichever way they go?**

Choose from the seven models that have interleaved thinking (reasoning between tool calls) Available through the Messages API on all three candidates:

* Claude Opus 5.5, Claude Opus 5 and Claude Opus 4.8
* Claude Sonnet 5.6, Claude Sonnet 5.5 and Claude Sonnet 5
* Claude Haiku 5.5

The three platforms are Claude Models on Google Cloud (Google managed), Microsoft Foundry (hosted on Anthropic) and Microsoft Foundry (hosted on Azure). The Azure-hosted option has the shortest list, and these seven models are its entire Available set, so it determines the overlap.